Four teams at a simulation company ship Zoom features on Android, iOS, macOS and a game engine, and each team has handled sign-in and version upgrades its own way. The engineering director wants one approach across all of them.

The `zoom-general` skill in the partner-built Zoom plugin (Anthropic's knowledge-work-plugins repository) has two use cases that align native implementations under one auth/version strategy. Native Meeting SDK Multi-Platform Delivery covers Android, iOS, macOS and Unreal, and needs `zoom-meeting-sdk` plus platform skills. Native Video SDK Multi-Platform Delivery covers Android, iOS, macOS and Unity, and needs `zoom-video-sdk` plus platform skills.

The lists differ in the engine: Unreal is named for the Meeting SDK, and Unity is named for the Video SDK. The director checks which SDK and engine her teams use, then opens `use-cases/native-meeting-sdk-multi-platform.md` or `use-cases/native-video-sdk-multi-platform.md`.